`/commercial-legal:matter-workspace close <slug>` archives a matter in the commercial-legal plugin (anthropics/claude-for-legal). The matter-workspace skill confirms that the folder `matters/<slug>/` exists, appends a "Closed" entry with today's date to `matters/<slug>/history.md`, and then moves the folder from `matters/<slug>/` to `matters/_archived/<slug>/`. One further step applies only if the closed matter was the active one. In that case the `Active matter:` line in the practice-level CLAUDE.md, the plugin's practice profile, is set to this value:

```
none — practice-level context only
```